A developer who signed in with the `ant` command-line tool and has no API key can still call the Claude Messages API at `https://api.anthropic.com/v1/messages` with cURL. Keep `content-type: application/json`, `anthropic-version: 2026-10-21` and the JSON body as they would be with a key, and swap the `x-api-key` header for a bearer token. The token comes from `ant auth print-credentials --access-token`, substituted into the header:

```bash
-H "Authorization: Bearer $(ant auth print-credentials --access-token)"
```